**The `Idle compaction` row in Claude Code's `/config`**

`Idle compaction` is a row in the `/config` menu of Claude Code, added in version 2.1.302 on October 16, 2026. It turns idle compaction off, and it also turns the feature back on later. That release changed the notices shown after an idle compaction as well, so that they began saying how to turn it off.